**Planning an invite bot for our Claude Console organization. I'll give it an Admin API key and be done, sound right?**

That plan won't work under the default setup. Inviting a member counts as a sensitive action, and in a Claude Console organization sensitive Admin API actions accept only an access token with the `org:admin` scope by default. An Admin API key isn't enough.

Put the token in `ANTHROPIC_AUTH_TOKEN`, unset `ANTHROPIC_API_KEY` (the SDK sends the key when both are set), and call the invite endpoint. In the Python SDK:

```python
client = anthropic.Anthropic()

invite = client.organization.invites.create(email="user@example.com", role="developer")
```

If the bot runs unattended, mint its token with Workload Identity Federation instead of an interactive sign-in.